**Deprecated `id` field in `BetaManagedAgentsDeletedVault`**

The `id` field of `BetaManagedAgentsDeletedVault` is deprecated. This object is the response of the Claude API's beta Delete a Vault endpoint, `DELETE /v1/vaults/{vault_id}`, and `id` is a string holding the unique `vlt_...` ID of the deleted vault. Code should use `vault_id` instead. Because `id` always has the same value as `vault_id`, switching from one field to the other yields an identical ID.